Nothing needs to be switched on before Claude can look at an image. A request to the Messages API can carry a picture right away, and so can a session in Claude Managed Agents. Both APIs list this capability, named vision, with the support status "Always on." That status describes the feature itself, while the accepted image source types depend on the platform in use.